A human spot read is the practice of having a person look directly at a handful of raw cases from an eval, the scored test suite behind a Claude API application. It complements the checklist-driven audit and is not replaced by it. A second pair of human eyes catches problems in the data that no checklist does, so the eval's user is advised to read several cases personally alongside the twenty-to-fifty-case sample that gets the formal per-case checks.